**`inferenceBedrockBaseUrl` and user consent**

`inferenceBedrockBaseUrl`, the Bedrock base URL key in Claude Desktop on 3P (Claude Desktop on third-party inference), is marked consent required. A value that a bootstrap server (a server that delivers configuration values to the app) supplies applies only after the user approves it, unless machine-scoped device management set that server's address. The `trustBootstrapDelivery` key overrides this default. No approval is needed for a value set in an MDM profile, the local configuration file or the Enterprise Admin Console.